Short sessions of a fashion lookbook reviewer on `claude-opus-5-5` succeed, while long ones are rejected once many captures pile up in the conversation, even though each capture is the same size as before.

With the browser use tool (`browser_toolset_20260801`), the Claude API doesn't downscale toolset images. A screenshot or zoom image is rejected when it exceeds the model's image size limits, or the stricter per-image limit that applies once a request holds more than 20 images. Long sessions cross that threshold.

The application should resize images before returning them, then scale Claude's coordinates back up by the inverse factor before dispatching. In Python, for screenshots shrunk to half size:

```python
factor = 0.5
x = round(target["x"] / factor)
y = round(target["y"] / factor)
```

Using one factor all session keeps screenshots a consistent size, which Claude relies on to infer the viewport.